Moving an autonomous agent workload from the Claude API to a cloud platform calls for a check first, because certain features and session behavior are different there. This caveat applies to Amazon Bedrock, to Claude Platform on AWS and to Claude Models on Google Cloud (Anthropic managed). All three, together with the Claude API itself, carry the beta of Anthropic's pre-built agent harness, Claude Managed Agents.